**Carry the job ID forward when the outcome arrives**

A job ID often appears in the block that tells Claude a slow call has started. That block can get overwritten. If the application dropped Claude's reply (an empty one, for example) and the work completes, the last `user` message in `messages` still holds the started notice, and the outcome takes its place with none of the in-progress wording. The identifier should survive the swap, as in "Render 88: 240 frames done". Async tools on the Claude Messages API handle a final result that meets the call's first running result in this way.